A developer adapting Anthropic's K-12 teacher skills checks a set of social studies worksheets and finds a closing open question on two tiers but not the third, with no mention of it in the teacher plan. Both are errors under the social studies reference of the `k12-lesson-differentiation` skill. Each student worksheet ends with one open-ended or reflective prompt, present on all three tiers and not optional for any. Examples include "What questions does this source raise for you?", "Whose perspective is missing from these sources?" and "How does this connect to something happening today?" The prompt is stored as `shared.reflect_prompt` and named in each tier's **Worksheet tasks** line in the teacher plan, because a printed task the plan never mentions is a failure.